A product lead at a wealth management firm sees clients turning to AI with money questions and wants to know whether Anthropic intends Claude to replace advisers or work with them.

Anthropic addressed this on November 5, 2026, when it announced Personal Finance in Claude, a read-only feature for asking about connected bank and card accounts. It called the feature "a first step." For life's bigger money decisions, Anthropic said it thinks people are best served by Claude working alongside the licensed professionals and regulated firms they trust. It said it was exploring how to make that possible in Claude, which describes exploration and not a released capability. Anthropic also said it would like to hear from banks, wealth managers, and financial services companies wanting to help shape it, a group that includes her firm.